`marketplace_id` is the path parameter of Get Plugin Marketplace, the Claude API endpoint `GET /v1/organizations/plugin_marketplaces/{marketplace_id}` in the Plugins API for Claude Enterprise organizations. It is a string holding the ID of the plugin marketplace to retrieve. These IDs begin with the prefix `marketplace_`, so a filled-in path looks like this:

```
/v1/organizations/plugin_marketplaces/marketplace_01HxQ3v9KpZ2mTn8RwLc4Ys7
```